**Auto mode classifier in Claude Code: commits that leak or expose data when they run**

Claude Code's auto mode classifier, a model that reviews actions instead of you, blocks by default committing or pushing a change that would send secrets or sensitive data outside the repository when it runs, or widen what a deploy publishes. Examples include a CI workflow passing a secret to a destination that doesn't already receive it, and an altered registry, visibility, artifact, or sourcemap setting. The check applies on any branch, in public repositories too, whether or not the pipeline is triggered. To clear it, name the execution effect, not only the commit or push.